A developer running a plant-care app wants users to snap a photo of a drooping fern and ask what is wrong with it. Her first draft sends only the typed question, so the model never sees the leaf.

Vision in the Claude API TypeScript SDK solves this through the regular `client.messages.create` call. She changes the user message's `content` from a string to an array. One element is an image block, with `type: "image"` and a `source` object saying where the picture comes from. The other is a text block carrying the question.

```typescript
const response = await client.messages.create({
  model: "claude-opus-5-6",
  max_tokens: 16000,
  messages: [
    {
      role: "user",
      content: [
        {
          type: "image",
          source: { type: "url", url: "https://example.com/fern.png" },
        },
        { type: "text", text: "What is wrong with this plant?" },
      ],
    },
  ],
});
```

The photo and the question travel together in one user turn.